**Q: New to this. I changed my harness to fix a preserved-thinking break, and the pair diff output looks exactly the same. What went wrong?**

There are two possibilities. The pair diff (`prefix_diff.py`) lists edits to earlier content on the request pair where a conversation first breaks, the edits that invalidate `thinking` blocks on Claude API models such as Claude Fable 5.1. Unchanged output means either a miss or a wrong diagnosis.

A miss happens when your slice of test conversations never ran the code path you changed. Extend the slice to cover that path, and don't claim more than the test showed. A wrong diagnosis means the change did not address the actual cause of the edit.